**Worked example: finding the MCP primitives in Claude's interface**

The Model Context Protocol (MCP) defines three core server primitives: prompts, resources and tools. All three can be seen at work in Claude's official interface. This example follows one person through a short session and labels each step.

**Step 1: the person clicks a workflow button below the chat input.** These buttons are examples of prompts. Each one is a predefined, optimized workflow, and a single click starts it. The person chose to begin the workflow, which is what marks it as a prompt.

**Step 2: the person uses "Add from Google Drive."** This feature illustrates resources, the primitive for data that the application controls. The application code determines which documents appear, and it also handles injecting their content into the chat context.

**Step 3: the person types "calculate the square root of 3 using JavaScript."** Here a tool comes into play, meaning a function that the model can call. The person asked for a result, but it is Claude that decides to use a JavaScript execution tool to run the calculation.

The session lines up with the primitives as follows:

| What happens in Claude's interface | Primitive shown |
|---|---|
| A workflow button is clicked | Prompt |
| The Google Drive integration supplies documents | Resource |
| Claude executes code or performs a calculation | Tool |

The first two rows correspond to features that the person interacts with on screen. The third works differently, because Claude uses tools behind the scenes when it executes code or calculates.